A business journalist reading an analyst's preview finds a statement that management guided sales growth to a certain range. Before repeating it, he needs the exact words, who said them, and on which call.

When the report follows the S&P Global earnings-preview-beta template (anthropics/financial-services repository), the appendix group "Transcript Claims" supplies all three. Each row carries the quoted excerpt, then the quarter's earnings call transcript with its `key_dev_id`, then the speaker's name and title. The Value column reads N/A. The template's source line looks like this:

```html
<span class="src-label">Source:</span> <span class="transcript-ref">[Q# FY#### Earnings Call Transcript]</span> (key_dev_id: [ID]) — [Speaker Name], [Title]
```

Its sample fact, "Management guided comp sales +3-4%", is backed by the sample excerpt "We expect comp sales growth of 3-4% in Q4, driven by continued strength in grocery and health & wellness."